**Briefing: the webinar on Claude in Microsoft Foundry**

**What it is.** "Claude in Microsoft Foundry: Building agents for production" is a webinar on claude.com that is available on demand. Its featured speakers are Caroline Matthews, who works in Applied AI at Anthropic, and Keiji Kanazawa, a Principal PM at Microsoft. The session focuses on building for production.

**Who it is for.** The intended viewers are developers and architects. More specifically, the webinar addresses those who have finished experimenting and are ready to take an agent powered by Claude into production on Azure.

**The background.** Claude models are now generally available in Microsoft Foundry. According to the webinar's description, this lets teams reach Claude models through the relationship that they already have with Microsoft. Three things are handled through Azure under that arrangement:

- billing
- authentication
- commitment retirement

**What the speakers walk through.** The walkthrough has three parts. It shows how to deploy Claude models in Microsoft Foundry, how to connect those models to real business workflows, and how to apply the governance and observability controls that production systems require. The description introduces these parts with the words "We'll walk through how to deploy Claude models in Microsoft Foundry."